# Migration checklist: moving Claude Code off Sonnet 4.5

Sonnet 4.5 has retired on four platforms: Google Cloud's Agent Platform, Microsoft Foundry, Claude Platform on AWS, and Claude Models on Google Cloud (Anthropic managed). Requests that Claude Code sends to Sonnet 4.5 on these platforms fail, and background tasks fail too.

## On every Claude Code version

Find each place where your configuration names Sonnet 4.5 and replace it with a newer model. Places to check include:

- the `ANTHROPIC_DEFAULT_SONNET_MODEL` environment variable
- the `ANTHROPIC_MODEL` environment variable
- the `--model` flag
- the `availableModels` allowlist, which limits the models users can select

## Before v2.1.332, on Agent Platform or Microsoft Foundry

Older versions can reach Sonnet 4.5 even when no setting spells out its name. On these two providers the `sonnet` alias resolves to Sonnet 4.5, and on Microsoft Foundry the default model does as well. Three more steps apply:

- Set `ANTHROPIC_DEFAULT_SONNET_MODEL` to a newer model such as `claude-sonnet-5`. On Microsoft Foundry, use the newer model's deployment name.
- Set `ANTHROPIC_DEFAULT_OPUS_MODEL` as well. Without it, the default model on Agent Platform can become the Sonnet model that you just set.
- Look at any enforced `availableModels` list. If it has `sonnet` and no Opus, put the newer model's ID in the place of `sonnet`.

On Agent Platform, the first two steps look like this:

```bash
export ANTHROPIC_DEFAULT_SONNET_MODEL='claude-sonnet-5'
export ANTHROPIC_DEFAULT_OPUS_MODEL='claude-opus-4-8'
```

Claude Code reads environment variables at startup, so restart existing sessions after the change.